Three error rows for the same case and repetition in a Claude eval do not signal a logging bug. They mean the attempt failed three times, possibly across several resumed runs, and each failure was added as a new line. If the fourth try works, the success written to `results.jsonl` takes precedence over all three. This is how the runner's errors sidecar behaves, because it is append-only across resumes.